A warehouse inventory assistant has gone quiet, and the developer's code shows "Done" every time it stops. Staff later find that some jobs were waiting for an answer. In Claude Managed Agents, the session status `idle` covers several situations. The agent may be awaiting a `user.message` to continue. It may be blocked until the client sends a `user.custom_tool_result` or a `user.tool_confirmation`. It may also be paused because the session budget cap was reached. The attached `stop_reason` tells why the agent stopped working, so the code should read it before choosing a label. A `stop_reason` of `requires_action` means the session is waiting on the client, and `budget_reached` marks the budget pause. The inventory app can show a different notice for each case.